Twelve models on the Claude API against eleven on Amazon Bedrock (bedrock-runtime) means a gap of a single model in the Messages API lists for classifier refusals, the HTTP 200 responses with `stop_reason` of `refusal`. The missing model is also absent from Microsoft Foundry (hosted on Azure) and Claude Platform on AWS, while Microsoft Foundry (hosted on Anthropic), Claude Models on Google Cloud and Amazon Bedrock all carry it. It is Claude Mythos 5.